# Reading TRES data in the invoice and bill matching skill

The `tres-invoice-bill-matching` skill belongs to the TRES Finance plugin for Claude Code. It links a blockchain transaction in the TRES ledger to an open invoice or bill in a connected ERP, meaning the accounting system: Xero, QuickBooks Online or NetSuite. One of its ground rules is to read before writing, so much of its operation list consists of tools and queries that change nothing.

Three of these are TRES MCP tools. `get_viewer` supplies the identity of the organization, while `introspect` and `build_query` serve schema discovery, which is how field names and argument shapes are checked.

The rest are queries. ERP connections are checked with `integration`, filtered on `isErp=true`:

```graphql
query { integration(first: 50) { results { id integratedApp isErp connectionStatus companyName } } }
```

A transaction is looked up by its hash through `transaction(identifier:)`. On the ERP side, `erpInvoices` returns invoices and `erpBills` returns bills, and both carry match suggestions embedded in their results. A separate query, `subTransactionToInvoiceMatchSuggestions`, offers suggestions that were computed in advance for pairing a sub-transaction with an invoice.

One query needs care. The skill lists `paymentToInternalAccounts` as the operation for COA-mapped payment accounts, where COA means chart of accounts. The skill also warns that this query maps wallet to asset on the TRES side and does not supply the `depositAccountId` that the `matchApAr` mutation needs, because that value is the id of an ERP integration account.